# Questions and answers: when something didn't load, copy or start in Claude Code

**My diffs are missing in VS Code. What should I try?**

Claude Code in VS Code reports this as `Diffs didn't load` or `Couldn't load the diff view or code colors`. Two actions are available for either wording: click a diff so that it tries again, or reload the VS Code window.

**Does my new session have the plan?**

Not if VS Code showed `Plan not copied: The new session starts without a plan file.` That message means the session you just started has no plan file. When the plan matters to your next steps, ask Claude in the new session to write it again.

**Who prints `Subprocess initialization did not complete within 60000ms`?**

The program that launched Claude Code does. This message is one of the wrapper and IDE errors, a group that comes from the launching program and not from Claude Code. `Claude Code didn't finish starting in time` is in the same group.

**Are all wrapper and IDE errors about startup?**

No. `Claude Code process exited with code N` reports an exit code, and `The connection to Claude Code ended before this message completed` reports a connection that ended early. The launching program prints both.

**Why does the category matter?**

Other Claude Code runtime errors and their recovery commands apply across the CLI, the Desktop app and cloud sessions, which all wrap the same Claude Code CLI. Wrapper and IDE errors are the exception, so look them up under that category name in the Claude Code error reference.